A developer at a small furniture retailer has been asked to show management a working Claude-powered application by Friday. She has read about the Claude API, but every attempt to wire up a project from an empty folder stalls on setup decisions. What she wants is a whole application that already runs, one she can deploy and then study.

Claude Quickstarts fit this need. They are deployable applications built with the Claude API, so she begins from a complete app and does not have to piece together fragments. They are hosted on GitHub, in the `anthropics/claude-quickstarts` repository:

https://github.com/anthropics/claude-quickstarts

She opens that repository, looks for the application closest to her goal, and deploys it as the starting point for her demonstration. If she later needs individual code samples, the Claude Cookbook is the separate resource that holds them.